The Graphify plugin lets Claude explore indexed repositories and the code relationships inside them. Claude can find where a symbol is defined, inspect callers (the code that calls a given piece of code) and callees (the code it calls), trace paths, and locate related files and tests. It can also investigate the likely impact of a change, using source locations and graph evidence.